ARAG Spain Insurance Products, the ARAG Spain connector for Claude, supports ARAG Home Rental at launch. ARAG Home Rental is an insurance product designed for landlords of residential properties in Spain. The connector's Claude marketplace listing leaves room for a wider range later, saying that additional ARAG products may be added in future phases.